**Q: LaunchNotes plugin for Claude: only writes announcements, right?**

Drafting announcements is one of three jobs. According to its listing in the Claude plugin marketplace, the LaunchNotes plugin also lets you turn feedback into roadmap items and recap how your launches land. The listing's wording is: "Bring LaunchNotes into your AI assistant — draft your announcements, turn feedback into roadmap items, and recap how your launches land, in your own voice." So the described scope covers announcement drafts, roadmap items built from feedback, and launch recaps, and the listing says this work is done in the user's own voice. The plugin carries the "Anthropic verified" label on that marketplace page.